The admin screen of an event-planning agent has a switch that turns context reuse for the consulting model on or off. Someone flips it while sessions are open. Afterwards costs jump and a few requests fail with a 400 error.

That switch edits `caching` on the advisor tool definition. The advisor tool (beta on the Claude Messages API, header `advisor-tool-2026-03-01`) lets an executor model consult an advisor model, and `caching` stores the advisor's transcript across calls within a conversation.

The value should be chosen once and left alone for the whole conversation, for two reasons. Turning it off and on partway through causes cache misses. Each toggle is also an edit to the request's `tools`, and such an edit can make the next request return a 400 error.

A safe design records the choice when a conversation starts and applies admin changes only to new conversations.